If a platform's buckets are in one Google Cloud project and its optional encryption key is in another, both projects need the same three services turned on. Run the command below once per project, changing the `--project` value each time:

```bash
gcloud services enable \
  storage.googleapis.com cloudkms.googleapis.com iam.googleapis.com \
  --project=BUCKET_PROJECT_ID
```

Creating the buckets and key follows, and the work isn't complete until Anthropic has been told to use them. Together these tasks form the storage step of Enterprise Frontier Safeguards (EFS), in beta for platforms serving end customers on Claude models on Google Cloud (Google managed).